Mei's agency wants Claude for Government to behave consistently across all its teams. So far she has sent a memo asking each organization's owner to choose the same product settings, and she worries that some owners will change them later.

Mei is a tenant administrator, one of the people who manage the deployment across every organization, so she can use the Config page of the tenant admin portal. It sets product settings that apply to every organization, replacing the memo with a single change. Locking is an optional second step: a locked setting is one that organizations can't override. Mei decides which settings must stay uniform and locks those. Organization owners continue to manage their own organization's users, seats, and settings in the organization admin portal, but they can't override what she has locked.